A real-estate site converts thousands of property descriptions into database rows overnight, using a JSON schema sent in `output_config.format`. The developer is about to delete all error handling, reasoning that a reply can never deviate from the schema.

Structured outputs on Claude Platform make Claude's responses follow the schema supplied with the request, but in rare cases a response might not match it. A large unattended job should be ready for such a case.

On models later than Claude 5.5, a stop reason, which the response gives to explain why Claude stopped, can indicate when a mismatch has happened. If the job runs on one of those later models, the developer can check the stop reason before writing a row and set flagged listings aside. That signal is tied to models later than Claude 5.5, so it should not be assumed for Claude 5.5 or earlier models.